Provenance tags in Claude for Legal skills should be attached to numbers, not to paragraphs, according to the repository's contributing guide. These bracketed tags tell the reader what needs verifying. The guide gives two examples:

```
[model calculation — verify against the notice clause]
[verify — consult wage-and-hour counsel before asserting or paying]
```

The first sits next to a date, and the second goes on the line where a back-pay number appears. The stated reason is that tags on surrounding prose get lost, while tags on the load-bearing digit do not.